# Questions and Answers: The Limits of commerce-builder

commerce-builder is a Claude Code plugin, made of skills and commands, in the anthropics/commerce-agents repository. These answers describe what it does itself and what it leaves to others.

**Does the plugin execute its own code?**
No. It runs no code of its own. Its commands read the reference repo, the commerce-agents code base, while they run.

**Which copy of the repository do the commands read?**
Any of three will serve: the checkout the plugin sits in, a local clone, or a fresh clone.

**Must a command be typed to take effect?**
Typing a command is one option. Commands also load when the conversation matches their description, which is the same way the plugin's skills load.

**Who sets up authentication for an agent built with it?**
The deployment does. According to the plugin's README, authentication is wired by the deployment, and the same holds for the memory controls that a deployment owes its users.

**Where are those items written down?**
The file `docs/safety.md` in the commerce-agents repository lists them.

**What if a skill or command describes something differently from the reference code?**
The reference code prevails. The README states the rule in one sentence: "Where this plugin's text and the reference code disagree, the code is right." A developer who notices a mismatch between the plugin's wording and the packages should go by the packages.